A fully clean EFS state takes more than `make reset` in anthropics/riv2025-long-horizon-coding-agent-demo, where a stale `agent_state.json` persisted through the reset. `bedrock_entrypoint.py` was changed to remove state files before starting the subprocess. The archived project's LEARNINGS.md lists two further options: state the limitation of `make reset` in documentation, or have the reset optionally wipe the `generated-app/` directory. The wipe would use `aws ecs run-task` to run this command in a container that mounts the EFS volume:

```bash
rm -rf /app/workspace/agent-runtime/generated-app
```

That sketched Makefile target is called `reset-efs`.